How does a program know which messages a late-arriving summary covers, if turns were added after it was requested? It notes the length of the history at launch and hands the request a snapshot instead of the live list. When the block returns, that stored number is exactly how many messages come off the front. In a Python implementation of background compaction, the Claude API beta enabled by `compact-2026-09-04`, the count comes from the line below, and the snapshot is passed to the request as the argument `messages=history.copy()`.

```python
sent = len(history)
```